Ahead of the winter season, a ski resort's secrets manager has placed a fresh billing token in an environment variable. A Python deploy step has to hand it to Claude, which answers season-pass billing questions in Slack.

The old token is stored as a `bearer` credential (a key sent in an HTTP header) in a Claude Tag Bundle, which holds outside-service secrets. Rotate it with the Claude Tag API, a beta for Claude Enterprise organizations only, using an Enterprise Admin API key with `write:claude_tag`. The credential ID goes first as a positional argument, and the Bundle ID goes in `bundle_id`:

```python
import os
import anthropic

client = anthropic.Anthropic()

secret = os.environ["NEW_BILLING_API_KEY"]

credential = client.beta.organization.claude_tag.bundles.credentials.update(
    "apc_01SvpyRQK3nN6eH9uhRA7n1q",
    bundle_id="capp_011CZkZjLP1cWxj5EtMmdgbq",
    auth={
        "type": "bearer",
        "headers": [{"name": "Authorization", "value": f"Bearer {secret}"}],
    },
)

print(credential.id)
```

Check the credential's hosts and settings beforehand, and include every header that it needs.